# Bug report template for hillclimb reports

Use these prompts when filing a problem with a `report.html` built from a state schema v2 `state.json` by the hillclimb eval tooling in the Claude API skill.

**1. Which data produced the report?** Copy the values from the grey header bar, which displays the optional `source` object:

```ts
source?: {
  path:         string,   // relative path of the data dir
  n_files:      number,
  content_sha:  string,   // sha256 over sorted (relpath, file-sha) pairs
  generated_at: string,   // ISO 8601
}
```

If the bar is missing, the state has no `source`, so describe the data directory in words.

**2. What did the adapter complain about?** Paste the stderr output of `build-report.mjs` under `--check`. Attaching `state.json` or `report.html` is no substitute, because `warnings` and `errors` (each `string[]`) and `trace_stats` (`object[]`) are stripped before those files are written. `load()` returns them in memory only. They are kept out of the files because they can include absolute paths and filesystem error text, so expect such text in what you paste.

**3. After which round was the report built?** This matters for complaints about `summary.narrative`. That markdown string is a model-authored executive summary that is rewritten after each round and finalized as a 4-part summary. Two people looking at different rounds can therefore quote different text without either copy being faulty.

**4. Where did you see a `"\u0001S:<key>"` value?** In the raw data embedded in `report.html`, such a value is expected. It refers to an entry in the `strtab` map (`{ [key]: string }`), and `hc-adapt.js` resolves it when the page loads. A `strtab` map inside `state.json` would be worth reporting, since it never belongs there.